After a merger, a crop-insurance company owns two Claude setups. One side builds a claims assistant on the Claude API in a Claude Console organization. The other side's staff use claude.ai in a Claude Enterprise organization. A developer asked to chart token consumption and spending for both expects to learn two unrelated reporting interfaces.

One API covers both: the Usage and Cost Analytics API reports token usage and cost for either kind of organization.

What differs is the credential, which the program needs before anything else. For the Claude Console organization, a Console Admin API key manages the whole organization, and only admins create one. For the Claude Enterprise organization, an Enterprise Admin API key works through the APIs its scopes cover. The developer can compare the Console side's results with the Usage page and Cost page in the Claude Console, which show what that organization uses and spends.